**Organization-wide product data deletion requests in the Claude Compliance API**

A request to delete one product's data for every member of an organization is logged in the Claude Compliance API activity feed. The record marks that the deletion was requested, and it always states the affected product in a field called `product`. That field holds either `"claude_duet"` or `"unspecified"`; no other value is defined. To pull these records from `GET /v1/compliance/activities`, pass the type `org_product_data_deletion_requested` in the `activity_types[]` filter.